**Beginner here. My Rust program prints `message.text()` straight away, and one Claude reply ended mid-sentence. What check am I missing?**

Look at `message.stop_reason` first. The Claude API Rust SDK (the beta `anthropic` crate) exposes it as an `Option<StopReason>`, and two values need handling before you use the text. `Some(StopReason::MaxTokens)` means the reply was cut off, and the fix is to raise `max_tokens`, the third argument to `MessageCreateParams::new`. `Some(StopReason::Refusal)` means the model refused, and `message.stop_details` has the details.

```rust
use anthropic::types::messages::StopReason;

match message.stop_reason {
    Some(StopReason::MaxTokens) => eprintln!("Truncated: raise max_tokens"),
    Some(StopReason::Refusal) => eprintln!("Refusal: {:?}", message.stop_details),
    _ => println!("{}", message.text()),
}
```

If you continue the conversation with `add_message`, don't add a reply that is empty, refused or cut off in a tool call.